**Sending the summary alone after compaction**

Left to itself, the SDK thread helper can replay a whole conversation after compaction at a token threshold. To carry forward just the summary on a message thread (beta; on the Claude API, Claude Platform on AWS or Claude in Microsoft Foundry), create a new thread from the helper's params and replace `messages` with a single `assistant` message. Two checks matter. A `"refusal"` stop reason means the helper withdrew that call's messages and you must include them again. The summary's `content` must also be something other than `null`. The only item in that `assistant` message is the `compaction` block.